**Q: I've written Claude plugins before. What are the conventions for adding a skill to anthropics/claude-for-legal?**

A: In Anthropic's Claude for Legal repository, a new skill is a `SKILL.md` file in its own folder inside the plugin:

```
<plugin>/skills/<skill-name>/SKILL.md
```

Give it the frontmatter that the existing skills use: `name`, `description` and `argument-hint`. Keep the description under 1024 characters, because the description is the trigger signal. Once added, the skill is invoked as `/<plugin>:<skill-name>`. A skill that is purely reference material should be marked in this way:

```
user-invocable: false
```